One field in the Claude Compliance API feed can hold four different kinds of identifier for whoever received or lost a role on a resource. Members and outside accounts appear by user ID, groups by group ID, organization-wide grants by the organization ID, and invitees known only by email address by an opaque "email:" key. That field is `target_id`, returned by `GET /v1/compliance/activities` on `role_assignment_granted` and `role_assignment_revoked` activities. It can also be missing or null, so code should not assume that it always holds a user ID.